An operations lead at a logistics company is planning a script to keep track of who belongs to each access group in her organization. Before she writes any code, she wants to know which membership actions she can automate.

The Claude API's beta organization endpoints for RBAC Group members offer three operations. She can list the members of an RBAC Group, add a User to an RBAC Group, and remove a User from an RBAC Group:

```
GET    /v1/organizations/rbac_groups/{rbac_group_id}/members
POST   /v1/organizations/rbac_groups/{rbac_group_id}/members
DELETE /v1/organizations/rbac_groups/{rbac_group_id}/members/{user_id}
```

Listing and adding share one path and differ by HTTP method, while removal appends the `{user_id}` of the person leaving. Her plan also has to account for one limit on adding and removing: membership of groups provisioned by an identity provider (source type `"scim"`) cannot be modified via the API.